An operations director gave her shop's hourly labor figure during setup and it was approved then. The plant never put it into an environment variable, so she asks whether quotes will mark it as tentative.

They will not. The quote-build skill in Anthropic's Claude for Manufacturing plugin recognises a confirmed rate, meaning one that the rates file records as given by a named person on a date and approved at onboarding. Such a rate is the plant's own number, as much as one set in an `MFG_*` variable.

It prices the job without the "placeholder rate — not confirmed" label that a provisional rate carries. The internal sheet cites it in this form:

```
plant profile, confirmed by <name> on <date>
```

A confirmed rate is left off both the assumptions list and the gaps list.